Tomasz is an IT administrator whose office is changing internet providers. He scripts most chores in C#, and he wants his script to check which network addresses his Anthropic organization allows and then swap in the new ones.

His script can do this with version 13.19.0 or later of the Anthropic C# SDK. That release, dated 2026-12-09, added support for the IP allowlist with two operations: reading it and replacing it. Tomasz can read the current list first and then replace it with the updated one.

Version 13.19.0 brought other administrative coverage that the same script could use. Three resources joined the Admin API: Connectors, Connector Requests and Connector Request Blocks. The release also added endpoints for Claude Tag Bundle repositories and plugins.